**Q: Does an MCP server re-challenge my webhook URL for every subscription and every refresh?**

No. The MCP Events extension (SEP-3415, created 2026-10-05, Final) caches endpoint verification, the proof that a callback URL wants deliveries, per `(principal, url)`. The principal is the same MCP identity used to authorize tools. After a successful handshake, an allowlist hit, or a match against the receiver's `/.well-known/mcp-webhook-receiver.json` document, that principal's subscriptions to that URL are covered across refreshes and across different `arguments`.

This key has two security effects. An attacker cannot multiply verification POSTs at a victim by varying `arguments`, and one principal's verification never waives the challenge for another principal using the same URL. The cache is in-memory and TTL-scoped, so a restarted server verifies again on the next subscribe.